Ingrid, a game developer, can't remove a plugin from Claude Code. A colleague who saw a similar error advised her to edit her settings file, but she has searched her settings and found nothing wrong. Her message begins like this:

```text
"<plugin>" was not uninstalled: installed_plugins.json
```

The words after the colon decide which problem she has. When they name a settings file, the uninstall stopped because that file may still enable the plugin through `enabledPlugins`, which is the case her colleague hit. When they start with `installed_plugins.json`, as hers do, the cause is different: `installed_plugins.json` holds content that her version of Claude Code can't read. Ingrid should therefore treat it as the error "`installed_plugins.json` holds a record this version can't read" and leave the settings-file steps aside.